Outbound-only connectivity is the network model of self-hosted sandboxes in Claude Managed Agents, the `self_hosted` environments where tools execute on your infrastructure. A worker, the process you run to pick up work and execute tools, long-polls Anthropic's work queue. The connection is initiated from your side, and Anthropic never dials into your network.